# Design note: what a 200 means when removing a service account from a workspace

Automation that cleans up workspace memberships through the Claude API has to interpret the Remove Workspace From Service Account endpoint with care, because several different situations share the status 200. The endpoint is `DELETE /v1/organizations/service_accounts/{service_account_id}/workspaces/{workspace_id}`.

**Repeats are safe.** The removal is idempotent. If the membership was already removed, whether by an earlier run or by an earlier attempt of the same run, the call still returns 200. A retry needs no separate branch for a membership that is already gone.

**The default workspace is a special case.** A service account's membership in the default workspace takes one of two forms, and a delete treats them differently:

- An *implicit* membership is one with no explicit row behind it. A DELETE against it returns 200, does nothing, and leaves the membership in place.
- An *explicit* membership row can be deleted, but the service account then reverts to the implicit `workspace_user` membership. It is not fully removed.

In both forms the service account remains a member of the default workspace after the call. A log line such as "removed from default workspace" would be false, so cleanup code should not derive that message from the status code.

**Addressing is a separate question from effect.** The endpoint mirrors `DELETE /workspaces/{workspace_id}/service_accounts/{service_account_id}`. The two paths reach the same membership, one from the service-account side and the other from the workspace side. Code organized around service accounts reads naturally with the first path, and code organized around workspaces with the second.